**Some fields in the claude-for-manufacturing downtime record are marked neither required nor optional. Which ones, and what should I know about each?**

Four stoppage fields have the behavior "Degrades" in the downtime record contract: `ended_at`, `duration_minutes`, `reason_code` and `shift`. The `ended_at` field is a timestamp with a zone or null, and null means that the machine is still down, not that the duration was zero. The `duration_minutes` field is an integer or null, and it stays null while `ended_at` is null. The `reason_code` field holds the plant's own code and is not remapped to a canonical set. The `shift` field is resolved against the site's shift pattern and day boundary. The record is emitted by `breakdown-diagnosis` and consumed by `daily-production-report`.